**Q: The shopping agent core in anthropics/commerce-agents uses pytest for its tests, right? What's the command?**

Right, the tests for the core package run with pytest:

```bash
pytest shopping-agent/core/tests
```

That command targets the tests of `shopping-agent/core`, the Python package `shopping_agent`, which holds everything that the shopping agent's three runtime paths agree on: the Messages API, the Claude Agent SDK and Managed Agents. The package includes modules such as `types.py`, `backend.py`, `config.py`, `prompt.py`, `gates.py` and `executor.py`. The turn loops are outside this directory, in `runtime-messages-api/` and `runtime-agent-sdk/`, and the hosted path's server is in `managed-agents/`.